**Selection Criteria: How AES Chose Claude on Google Cloud**

When the energy company AES set out to automate its internal safety audits, four considerations led it to Claude on Google Cloud. They are recorded in Anthropic's AES case study, which does not specify a Claude model version, so the performance statements below describe AES's experience with its own deployment.

1. **Would the data be secure?** Security was paramount. Running Claude on Google Cloud gave AES the enterprise-grade security it needed for its sensitive data. Dr. Marwan Sherri, Data Scientist at AES, said, "Integrating Google Cloud with Claude made it easier to get approval to start API calls. Because it's already integrated and all security issues are addressed."

2. **Would it be fast and accurate enough?** Performance was another critical factor. Sherri set the bar relative to human auditors: "Claude is accurate and quick. We need this process to be 100 times faster than a human."

3. **Could it run a team of agents?** AES planned a multi-agent framework, in which several AI agents share the audit work. The case study says that Claude's ability to follow instructions precisely was essential to that framework, and that its support for higher API call volumes enabled better synchronization of the agent system.

4. **Did it fit the existing platform?** AES was already a Google Cloud user, and that familiarity accelerated development and deployment. Sherri explained that launching anything through Google Cloud calls for an API call integration, so that the tool can be integrated with the project-based configuration to solve issues such as permission levels or the service account.